"Did we check what already exists?" comes up during crit week at Sunita's retail company, after the design work is done. As head of design, she wants the check to happen first.

A pattern consistency audit in Claude Cowork, which finds existing instances of a pattern and recommends one to reuse, should run before any new pattern enters review. After running one, Sunita saves it as a custom skill:

```
Save this as /pattern-audit. It should take a pattern name, search Figma, the codebase, and Amplitude for existing instances, and write the side-by-side with a reuse recommendation to Design-system/Audits/<pattern>.md.
```

The `/pattern-audit` skill is then called with one line, swapping the pattern name each time, and the side-by-side comparison lands in `Design-system/Audits/<pattern>.md`.